A freelance contractor has two days to finish a feature for a client. A list of the client's coding rules has appeared in his session, and he needs to know which ones he must follow and which are only suggestions.

The answer is attached to the rules themselves. In the Qodo plugin for Claude Code, the qodo-get-rules skill fetches applicable standards from Qodo's rules database, and the rules it returns carry severity levels. There are three: error, warning, and recommendation. Their purpose is to show which rules are strict requirements and which are advisory. The list is also ranked by relevance to the task, so he has two separate signals: the ranking tells him how closely a rule relates to his work, and the severity tells him how binding it is.